**`query()` with tool search and a remote MCP server (TypeScript)**

This Claude Agent SDK call registers a remote MCP server in `mcpServers`, pre-approves all its tools with the wildcard in `allowedTools`, and uses `auto:5` so tool search activates when deferrable definitions reach 5% of the context window. A single-shot `query()` throws after yielding an error result, so try/catch wraps the loop. Replace the URL with your own server's.

```typescript
import { query } from "@anthropic-ai/claude-agent-sdk";

try {
  for await (const message of query({
    prompt: "Find and run the appropriate database query",
    options: {
      mcpServers: {
        "enterprise-tools": {
          type: "http",
          url: "https://tools.example.com/mcp"
        }
      },
      allowedTools: ["mcp__enterprise-tools__*"],
      env: {
        ...process.env,
        ENABLE_TOOL_SEARCH: "auto:5"
      }
    }
  })) {
    if (message.type === "result" && message.subtype === "success") {
      console.log(message.result);
    }
  }
} catch (error) {
  console.log(`Session ended with an error: ${error}`);
}
```